**For a phone-sized screen, my understanding is that you pad the screenshot for computer use. Have I got that right?**

You have. For lower resolutions or smaller devices, with mobile devices as its example, the Anthropic Computer Use Demo README recommends adding black padding around the display area until it reaches 1024x768. That target is XGA, the resolution the README recommends when you implement computer use yourself. Screens above XGA get different treatment: the README says to scale the image down to XGA, have the model interact with the scaled version, and map the coordinates back to the original resolution proportionally.